"What do I need to ask IT for?" wonders a new hire at a greenhouse sensor manufacturer, who has been told to automate which repositories Claude can reach from Slack.

The work goes through the Claude Tag API, a beta (header `experimental-claude-tag-2026-10-21`) limited to Claude Enterprise organizations. Repository access is held in a Claude Tag Bundle, which applies wherever it is attached in Slack. On top of the general Claude Tag API prerequisites, the request to IT has three items:

- An Enterprise Admin API key, placed in `ANTHROPIC_API_KEY`. The scope `read:claude_tag` allows reading the Bundle's lists, and `write:claude_tag` allows changing them.
- The Bundle's ID, which begins with `capp_`, as in `capp_011CZkZjLP1cWxj5EtMmdgbq`.
- GitHub setup: every repository to be added must sit in a connected GitHub organization, where Claude's GitHub App reaches it.